**My connection to a Claude Managed Agents session dropped halfway through. How do I pick it back up without handling things twice?**

Combine two reads. After reconnecting to the Claude Managed Agents session, first list its past events and record the ID of each one. Then tail the live event stream and skip any event whose ID you have already recorded. An event can show up both in the history and on the new stream, and the ID check keeps it from being processed twice. In the Anthropic Java SDK, which exposes Managed Agents under the beta namespace, history comes from `client.beta().sessions().events().list(session.id())` and live events come from `client.beta().sessions().events().streamStreaming(session.id())`. Open the stream before you list the history, and iterate it afterward.